**The `--advisor` flag with a less capable advisor**

When you start Claude Code with the `--advisor` flag in non-interactive mode, and the advisor is less capable than the main model, the run is not blocked. It starts anyway, and a warning is written to stderr, provided the run isn't a background session:

```text
"<advisor>" cannot advise "<main model>" (the advisor must be at least as capable as the main model). The advisor will not be used for the main model.
```

In an interactive session, this warning goes to the debug log only.